**Same step, ten thousand support tickets**

*Asked by a data engineer:* I need Claude to apply one multi-step triage routine to a huge pile of exported tickets sitting on my disk. Messages API is my only route, right?

*Answer:* No, you have two. A large job that repeats one step across many items can be built on the Messages API, and Claude Managed Agents is another way to build it. Weigh two trade-offs before choosing Managed Agents. First, it is in beta. Second, your ticket exports can't simply stay on your disk: files have to be uploaded, or a GitHub repository has to be mounted. Check too that Managed Agents is available on your platform. If those conditions don't suit you, the Messages API plan remains a valid way to finish the job.